A principal engineer finds his review queue overflowing, and much of what lands there isn't ready for his attention. Capitec put a first check ahead of its human reviewers. According to Anthropic's customer case study, the South African bank screens every code commit with Claude before a senior engineer sees it, and Claude sends back at least half of the commits for missing the quality bar, meaning that they fall short of the bank's standards. The reason given is volume: commit and pull request volume at Capitec has grown roughly tenfold, so Claude screens each commit before a human reviews it.